**Questions that call for a web search**

Some requests go beyond what Claude learned in training: a user asks about a recent development or a current event, or about specialized material absent from the training data. Others depend on verification or freshness, as when a fact has to be checked against an authoritative source or a research task needs up-to-date information. All of these are the best-suited uses of the Claude API's built-in web search tool, which an organization first turns on in its settings console.